An expanded finding is where Claude Managed Agents risk detection explains why it flagged an agent. It has three sections, each answering one question:

- **What Claude found** describes the act: what did the agent do?
- **From the transcript** shows the evidence: what proves it?
- **What to do** recommends a fix: how should it be repaired?

An administrator sees these sections by expanding a finding among the agent's findings, which are grouped by session.